While porting a podcast show-notes generator from Python to TypeScript, a developer copies the error handling line by line. The Python code has a fallback for any HTTP error response from the Claude API, and the developer can't find a class of the same name in the new language.

That fallback is `anthropic.APIStatusError`, and of these two SDKs only Python has it. The base exception class that both share is `APIError`: `anthropic.APIError` in Python and `Anthropic.APIError` in TypeScript.

In the Python version, `except anthropic.APIStatusError as e` handles any non-2xx response not caught by an earlier clause. The TypeScript port ends with an `instanceof Anthropic.APIError` check instead. One adjustment comes with the swap: in TypeScript, `APIConnectionError` (network failure) is a subclass of `APIError`, so it has to be tested before the base class.